**New event types with eager tool input streaming?**

None. When a Claude API tool sets `eager_input_streaming: true`, which stops the API from buffering that tool's input, the stream carries the same sequence as before:

```text
content_block_start -> input_json_delta × N -> content_block_stop
```

Two things change. The first is timing: the `input_json_delta` fragments are sent as they are generated instead of after each parameter is complete. The second is the validation guarantee: the API doesn't validate the parameter first, so your code has to cope with invalid JSON in the accumulated fragments. On Claude Opus 5.6 and Claude Sonnet 5.6, adding `strict: true` to the tool keeps the check in place, and the input can then arrive all at once at the end.